**Q: I'm new to running our Cyber Verification Program setup. Can any approved person on the team invite a colleague or create a credential for a script?**

Being an Approved User isn't enough for that. Under Red Team Access and Specialized Access in Anthropic's Cyber Verification Program, only named administrators may make these changes on the Granted Workspace, which is the workspace covered by your grant:

- adding members
- changing roles
- creating workload identities
- creating credentials

An Approved User who performs or supervises the approved work but is not a named administrator has to go through one. If an analyst needs a workload identity for an automated job, for example, a named administrator creates it.